Model-access destinations of a self-hosted Claude Managed Agents server come in up to three kinds. The first is the inference provider, which answers model calls. The second is the services that issue the server's credential for model calls, if that credential comes from a service. The third is a cloud provider's service for listing models, if the provider lists its models separately. Web search and web fetch add no server connection: the inference provider runs them where it offers them, and both are off until you turn them on in the server's settings.